**What ends up inside Claude's reasoning blocks for each display option?**

*Writing test fixtures, need to know what to expect.*

The `thinking.display` value on your Messages API request determines it:

- `"summarized"` fills reasoning blocks with summary text.
- `"omitted"` leaves them empty.
- `"updates"` also leaves them empty, because its summary text goes only into progress update blocks. It needs the `thinking-display-updates-2026-08-18` beta header.
- `"titles"` gives zero or more thinking titles, and only if you stream the response. It needs the `thinking-display-titles-2026-12-01` beta header.

For fixtures, cover the case of a `"titles"` reasoning block with no title and one with several. Also include a response with no block, which is what you get under any value when Claude skips thinking.